**Two ways forward for a gateway in front of the Claude API**

Change the gateway or change the client: those are the choices when an intermediary reads or sets `X-Api-Key` and you adopt the Anthropic SDKs or `ant` CLI for API version `2026-10-21`. The first route teaches the proxy or gateway to use `Authorization`, the header that now carries the key as a bearer token. The second has your client put the key in `X-Api-Key` itself. For `ant`, check any gateway reached through `--base-url` or `ANTHROPIC_BASE_URL`.